After a data migration wrapped up, Priya, an engineering manager at an online retailer, wanted the migration's service account moved from `workspace_admin` to `workspace_user` in the analytics workspace. She worried that setting a second role would stack on top of the first and leave the admin role in place.

It does not stack. In the Claude API's beta organization API, Update Service Account Workspace Member takes a body parameter named `workspace_role`, of type `BetaNoBillingWorkspaceRole`. It holds the service account's new role in that workspace, and the new role replaces the current one. Priya sends this body to `POST /v1/organizations/workspaces/{workspace_id}/service_accounts/{service_account_id}`:

```json
{
  "workspace_role": "workspace_user"
}
```

Afterwards the account holds `workspace_user` in that workspace. The membership has to be explicit, and she authenticates with an OAuth access token with the `org:admin` scope, not an Admin API key.